Claude asks to move `/memories/q1.txt` to `/memories/report.txt`, but a file named `report.txt` is already stored there. Your code leaves that file as it is and sends back the result below. Had `q1.txt` been absent, the reply would instead be `Error: The path /memories/q1.txt does not exist`. These are the two recommended failure messages for `rename`, the move command of the Claude API memory tool.

```json
{
  "type": "tool_result",
  "tool_use_id": "toolu_01C4D5E6F7G8H9I0J1K2L3M4",
  "content": "Error: The destination /memories/report.txt already exists",
  "is_error": true
}
```